**Q: I've got five family members to buy stocking stuffers for and only a week left. If I just describe them to Claude, what do I get back?**

You get a personalized shopping list, organized by recipient. Give Claude each person's age, interests and habits, plus any constraints. For example: "Dad (67), likes golf and grilling, diabetic so no candy" or "Daughter (9), loves art projects, reads constantly, very into her pet hamster." Then ask for a shopping list you can reference.

Claude's list includes specific product suggestions for each person and the reasoning behind each choice. It also comes with a store-run strategy that keeps the number of trips down, such as noting which two or three stores cover most of the list.